**Q: What can I set in a `multiagent_20261001` block, and what's on by default?**

This Claude Managed Agents block (beta; not available on Amazon Bedrock) has three settings, and each one is enabled or disabled on its own.

- `workflows` turns on dynamic workflows, where the agent writes a program that runs many agents in the background. It is enabled by default, and `workflows.predefined_agents` holds up to 20 agents.
- `subagents` turns on delegation to the agents you list and to agents that the agent defines itself. It is enabled by default, and `subagents.predefined_agents` holds up to 20 agents.
- `advisor` turns on an advisor model that the agent can consult for guidance. It is disabled by default, and it takes a `model` and no agent list.

The limit of 20 applies to each list separately.